# Organization grants and blanket capability-access modes

The `anthropic_rbac_role_permissions` data source in the Anthropic Terraform provider (public beta) reports an RBAC role's permissions as rows, each with an `action` and the `resource` it applies to. When the resource is an `organization`, the action belongs to one of three families.

The first family is the product-feature entitlement, of which `chat` is an example. The second is the admin-panel permission entitlement, whose names follow the pattern `permission_*`. The third is the blanket capability-access mode, a single action that stands for many product-feature entitlements at once. Two such modes exist: `capability_access_all` and `capability_access_all_ga`.

According to the provider's documentation, `capability_access_all` grants every product-feature entitlement with one exception, `inference_hooks_inspection`. A role holds `inference_hooks_inspection` only through a row of its own.

The narrower mode, `capability_access_all_ga`, starts from the entitlements that `capability_access_all` covers and grants the subset that is for stable features. That subset is taken as it stands at permission-check time, the moment the permission is checked.

Both modes share a limit: neither grants model-access entitlements. A row reading `capability_access_all` therefore covers product features other than `inference_hooks_inspection`, and it confers no model access.

Blanket modes affect how a role's access should be counted. The documentation warns any consumer that enumerates a role's per-feature grants to treat a blanket row as granting every product-feature entitlement it covers. A program that counts only rows naming individual features, and skips the `capability_access_all` or `capability_access_all_ga` row, will under-report the role's effective access.